**Who do I talk to at Anthropic about zero data retention? We aren't customers yet.**

Contact Anthropic's Sales Team. It handles zero data retention (ZDR) questions from both current and prospective customers of Claude Platform and of Claude Code on Enterprise plans, so you can ask before you sign up. ZDR is an arrangement, subject to Anthropic's approval, under which Anthropic does not store your inputs or outputs except where needed to comply with law or combat misuse or harm. When you get in touch, say so if you have multiple organizations, because Anthropic reviews and applies ZDR requests on a per-organization basis.